To switch to a different Claude model, or to turn the effort level up or down, look beside the send button. The control found there is the model menu, and it handles both settings. A user who wants faster answers for brainstorming or simple formatting would use it to lower the effort level first, then to pick a less capable model if more speed is still wanted.